A full-stack developer at a publishing house has a library in one folder and her own app in the folder beside it. She wants the app to use her local copy of the library.

For the Anthropic SDK for TypeScript, the CONTRIBUTING.md of anthropics/anthropic-sdk-typescript calls this linking a local copy. One command runs inside the clone, and a second runs in the other package, naming `@anthropic-ai/sdk`:

```sh
# Clone
$ git clone https://www.github.com/anthropics/anthropic-sdk-typescript
$ cd anthropic-sdk-typescript

# With yarn
$ yarn link
$ cd ../my-package
$ yarn link @anthropic-ai/sdk

# With pnpm
$ pnpm link --global
$ cd ../my-package
$ pnpm link --global @anthropic-ai/sdk
```

Here `my-package` stands for her app's folder. She picks one set of commands: the yarn pair uses plain `yarn link`, while the pnpm pair carries the `--global` flag both times. Linking is one of two ways to use the repository from source; the other is installing from git.